July 21, 2025 marked the point after which every request to three older Anthropic models came back as an error. The reason was retirement of the models on that date, and it affected all requests without exception. The three models withdrawn from the Claude Platform were Claude 2.0, Claude 2.1, and Claude Sonnet 3.